Two kinds of uncertain number can appear on a nonconformance report (NCR). One is a suspect quantity that has been widened but still covers only what can be counted. That figure is a floor, so "at least" precedes it wherever it is printed and `qty_suspect_is_minimum` is set. The other is a count of parts found that nobody recorded. No number is supplied in that case: `qty_found` stays null and is accompanied by `qty_found_reason`. Both instructions to Claude belong to the `ncr-writeup` skill of Anthropic's Claude for Manufacturing plugin.